A theater's box-office assistant must answer within three seconds, and the manager receives two options described only as "cheap" and "quick". She can't choose from adjectives.

In Claude API latency work where a paid lever was measured, the two results are the best at no more than today's cost and the best within the cost limit. Each is described by the same four items: seconds, quality, cost per task and how many runs stand behind it. Beneath each goes what every kept change contributes.

Because the manager gave a target, the report also says whether each result meets three seconds. Sometimes a single configuration is both results, and the report then says so. No billed run is made just to complete the description.